**A reminder that still arrives when scheduled tasks are off**

Marcus coordinates building inspections. His organization has turned off scheduled tasks in Claude Desktop, and the reminder he asked Claude for in a Cowork task never showed up.

His organization deploys Claude Desktop with its own model provider and has turned on the project coordinator, which gives Cowork projects threads. Under those two conditions there is a second way to set a reminder: from the menu of a thread in the project. Claude delivers that reminder in the project's chat, and its message appears in a box. While scheduled tasks are turned off, this is the only kind of reminder that comes, so Marcus opens the thread's menu and sets it there instead of asking for it in the conversation.